**An import rejects rows with a blank required column**

A satellite imaging company loads its Claude Enterprise spending into a database table with one row per model. The model column is marked as required, and some inserts fail because the incoming value is empty. The developer's stopgap is to skip those rows.

Skipping them drops part of the reported spending. When a cost or usage report from the Claude Enterprise Analytics API is grouped by `model`, usage or cost that isn't attributed to a model comes back with `model: null`. Code execution and some flat fees are examples. These rows can have `context_window: null` too.

The table should allow nulls in both columns, or map them to a label such as "unattributed". One related detail affects older data: before November 1, 2026 (UTC), some of these rows have `model: "no-model"` instead of `null`, and both values should be treated the same.